An operations manager moved his team from Claude Opus 4.8 to Claude Opus 5.5, and a colleague has asked why the newer model occasionally passes a request to another model or refuses it. The explanation lies in capability. Claude Opus 5.6, Opus 5.5 and Opus 5 are more capable than Opus 4.8 in many areas, and Anthropic set their safeguards in line with those gains.

He can also tell his colleague that the safeguards are still being adjusted. Anthropic continues to refine them so that they block fewer legitimate requests. That work includes fine-tuning the classifiers, which are the automated safety checks run on requests, to reduce false positives, and factoring in a range of account trust signals. Feedback from users helps guide it, so his team's reports of wrongly flagged requests are worth sharing.